While an agent is still working in another window, a game programmer named Anders tries to update what his Windows sandbox may read from his user folder. The command changes nothing and fails.

Anthropic Sandbox Runtime (srt) on Windows (alpha) writes, refreshes and removes the profile read grant only while none of the user's sandbox sessions or commands is running. This keeps a session's view of the profile fixed from its start to its end. While one is running, `grantWindowsProfileRead()` (`srt-win profile grant`), `srt-win profile forget` and uninstall write nothing and fail with `profile_grant_blocked_by_session` or `kept_grants_in_use`.

The refusals tell Anders what to close. They name the processes and say for each whether it is a session or command, holds a session grant or deny, or runs on a kept write root. He closes the running sessions and runs the command again.